**Inherited a setup where easy turns go to a cheaper Claude model with its own system prompt. How do I handle conversations in flight?**

Keep sending each model its last version of `system` and `tools`, but expect a remaining failure. In preserved thinking on the Claude API, a model that can read another model's `thinking` blocks then runs the prefix check on them, verifying that the conversation before each block is unchanged. With per-model `system` or `tools`, that check still fails wherever one model runs it on another's blocks. On that model's requests, send `prefix_mismatch_behavior` as `"drop_block"`. This value needs `adaptive` thinking; without it, move to one shared `system` and `tools` and delete all earlier thinking once.